Next quarter's budget for a sports recap generator was drafted from prompt sizes logged while it ran on Claude Opus 4.5. The team is now migrating to Claude Fable 5.2, and the plan is to carry the logged sizes forward.

Those figures should be replaced. Usage and billing on Claude Fable 5, 5.1 and 5.2 and Claude Mythos 5, 5.1 and 5.2 reflect the tokenizer introduced with Claude Opus 4.7, which counts roughly 30 percent higher than older models, depending on content. Counts from a model before Claude Opus 4.7 shouldn't be reused to estimate costs or context window fit.

The Claude API's token counting endpoint produces fresh numbers when given the target model ID, as in this Python call:

```python
import anthropic

client = anthropic.Anthropic()

response = client.messages.count_tokens(
    model="claude-fable-5-2",
    messages=[{"role": "user", "content": "Recap last night's match."}],
)
print(response.json())
```

The returned `input_tokens` estimate replaces the logged size.